**Q: A colleague says that enforcing a JSON schema means giving up extended thinking and waiting for the whole reply in one piece. Is she right?**

She isn't. Structured outputs, the Claude API feature that holds a response to a JSON schema through `output_config.format` or holds tool inputs to their schemas through `strict: true`, work with both extended thinking and streaming.

Two more features are compatible: the Batches API and token counting. You can therefore put schema-constrained requests in a batch job, or count a request's tokens with structured outputs in use.

She may be thinking of the real conflicts. Citations can't be combined with structured outputs (the request returns a 400 error), and neither can message prefilling.